`references/mail.md` is a reference file in the rest-api skill of the Zoom plugin, a partner-built Claude plugin kept in Anthropic's knowledge-work-plugins GitHub repository. Its full path is `partner-built/zoom-plugin/skills/rest-api/references/mail.md`. The file describes itself as the authoritative endpoint inventory for the Zoom Mail API, and it mirrors the official Zoom API Hub OpenAPI document for the Mail product area.